**Handling eager tool input with no SDK in the way**

Without an SDK, nothing assembles or inspects streamed tool arguments except the client's own code. A cURL script or raw SSE reader talking to the Claude API collects the `partial_json` pieces of a tool that has `eager_input_streaming` enabled (parameters sent unbuffered and unvalidated) and concatenates them in order. Parsing alone is not the end of the work, because the resulting value still has to be validated against the tool's schema. The parse itself should be a strict one, done with `JSON.parse`.